# How to count the tokens of a Claude API request with curl

The beta endpoint `POST /v1/messages/count_tokens` of the Claude API counts the tokens in a Message without creating it.

**1. Send the body.** Supply `messages` and `model`. Fields such as `system`, `thinking` and `tools` are optional.

```bash
curl https://api.anthropic.com/v1/messages/count_tokens \
    -H 'Content-Type: application/json' \
    -H 'anthropic-version: 2026-10-21' \
    -H "Authorization: Bearer $ANTHROPIC_API_KEY" \
    -d '{
          "messages": [{"content": "Hello, world", "role": "user"}],
          "model": "claude-opus-5-5",
          "thinking": {"type": "adaptive"}
        }'
```

**2. Read the total.** A successful call returns a `BetaMessageTokensCount` object. Its `input_tokens` number is one total that covers the messages, the system prompt and the tools you provided. The response has the following shape, and the numbers depend on the request:

```json
{
  "context_management": {
    "original_input_tokens": 0
  },
  "input_tokens": 2095
}
```

**3. Check for context management.** Context management controls how Claude handles context across requests, such as whether function results are cleared. The response field `context_management` is either null or a `BetaCountTokensContextManagementResponse` describing what was applied to the message. Inside it, `original_input_tokens` gives the count from before context management took effect. Test for null before reading the nested number.

**4. Handle failures.** When the endpoint returns one of its own error codes, the code is the value of `error.details.error_code` in the response body. The general HTTP errors that any Claude API method can return are also possible, so a script should be ready for both kinds.